`any` and `tool` are the tool choice values that force tool use, and Claude Sonnet 5.6 does not support them. A Messages API request to `claude-sonnet-5-6` that uses either one can come back with a 400 error. The values that remain valid are `auto` and `none`. Code that depended on `any` or `tool` on an earlier model needs an alternative to forced tool use when it migrates.